**The origin matches our CRM's URL. Isn't that proof enough?**

*The tool call frame shows `"origin": "https://mcp.crm.example.com"`, so I was going to allow it.*

Only if `verified_origin` is `true` as well. In Inference hooks (Claude Enterprise only), every `tool_info` object that includes `origin` also includes `verified_origin`. A value of `true` says Anthropic itself connects to that server. A value of `false` says nothing more than that Anthropic hasn't confirmed the origin. That pairing is the sole confirmation of a server's address. Never allow a call because of its name or `tool_info.type` alone, since a different tool can present identical values. In Python:

```python
def is_crm_server(block):
    info = block["tool_info"]
    return (info.get("origin") == "https://mcp.crm.example.com"
            and info.get("verified_origin") is True)
```